**I push most of my commits from a cloud session these days. Do I still count as the author toward `seats` in Claude Approvals?**

You can, under specific conditions. Claude Approvals lets an author with write access count as a required approver without approving, in a `seats` set that includes them, and pushing from a cloud session doesn't automatically remove that.

The pull request has to be one that you opened. The cloud session has to make and sign the latest commit, and it has to push that commit with your github.com account.

One exception overrides all of this: you don't count this way if the pull request changes a protected file, meaning a file that controls review, such as a policy file, the root `REVIEW.md`, or a `CODEOWNERS` file.